**1Password for Claude**

1Password for Claude, in beta on macOS, lets a Claude in Chrome task continue past a login page. When the task requires signing in, Claude can request the login from 1Password instead of stopping. The user approves each request with biometrics. 1Password then fills the credential directly, which means Claude never sees the password or the one-time code.